**I've built chatbots for years, and step one was always a classifier that sorts each message by intent. I take it a commerce agent on Claude starts the same way?**

Not in the design that Anthropic's September 2, 2026 commerce agents guide describes. That architecture has no intent router in front of the model to segment the conversation, and no set of domain-specific agents behind it.

The core is one model in a standard agent loop. The model reasons about a goal, explores context, takes actions through tools, learns procedures through skills, asks clarifying questions, and observes the results. It continues until the goal is accomplished. Skills are sets of instructions that load into that same agent, and the tools call the systems the business already runs.